In late October 2025, an online auction house had two Claude projects and one question about models. The first was an agent that rewrote the legacy bidding code over many steps. The second tagged a flood of incoming listings and answered bidders live, on a tight budget.

Two recent launches lined up with the two jobs. Claude Sonnet 4.5, released on September 29, 2025, was presented as Anthropic's best model at that time for complex agents and coding, with the highest intelligence across most tasks, so it suited the rewrite agent. Claude Haiku 4.5, released on October 15, 2025, was then the fastest and most intelligent Haiku model, with near-frontier performance. It targeted real-time applications, high-volume processing and cost-sensitive deployments requiring strong reasoning, which described the listing and bidder work. Both rankings describe the lineup at those launch dates; newer models followed.